An "undo" button is on the wish list for a car-rental company's admin console, which manages the firm's Claude Enterprise plugin collections. The plan was to clear a collection's baseline access so that it returns to its untouched state.

The Plugins API does not allow that reset. On a plugin marketplace (the collection), `default_installation_preference` cannot go back to `null`: a marketplace that has received a default keeps one, just as in claude.ai. The button can only write another value, such as `not_available`.

That field is also the only one an update can change, and it is required. In the Python SDK:

```python
import anthropic

client = anthropic.Anthropic()

marketplace = client.organization.plugin_marketplaces.update(
    "marketplace_01Lp8uM5qS1yG6tV3aW4kQ7r",
    default_installation_preference="available",
)
print(marketplace.default_installation_preference)
```

The call takes an Enterprise Admin API key with `write:plugins` and applies to organization-owned marketplaces; a member's personal marketplace returns `403`.